Before building the Claude Gateway image for the Cloud Run Terraform example in anthropics/claude-code, the downloaded binary's sha256 is verified against the release manifest, and a mismatch removes the file:

```bash
WANT="$(curl -fsSL --proto '=https' "${BASE}/${VERSION}/manifest.json" \
 | tr -d '[:space:]' | grep -oE '"linux-x64"[^}]*' | grep -oE '[a-f0-9]{64}' | head -1)"
[ "$(openssl dgst -sha256 ../claude | awk '{print $NF}')" = "${WANT}" ] \
  && echo "sha256 OK" || { echo "checksum mismatch" >&2; rm -f ../claude; }
```

Here `BASE` is `https://downloads.claude.ai/claude-code-releases` and `VERSION` comes from its `/latest` path. The file is the public Claude Code linux-x64 binary, which carries the `gateway` subcommand; the Dockerfile expects it at `gcp/claude`. The script `../setup.sh` does the same work automatically in §3.